While tidying configuration, a platform engineer named Tomasz finds two spellings of what looks like one Claude Code plugin name. One is in the launcher his team wrote to start Claude Code, and the other is in a colleague's draft of the company policy. He wonders which one counts.

Both refer to `sec-default`, the mod built into Claude Code as the security default for organizations. The plugin reads its options only under `cc-plugin-sec-default@builtin`, the id the CLI builds it in under. The shorter `sec-default@builtin` is the earlier id. The CLI still takes a restriction under it, but from a host's `--managed-settings`, meaning a program that starts Claude Code with that flag. For the administrator's managed settings, Tomasz uses the current id:

```json
{
  "pluginConfigs": {
    "cc-plugin-sec-default@builtin": {
      "options": { "allowManagedModsOnly": true }
    }
  }
}
```